**`org_claude_code_zero_data_retention_disabled`**

`org_claude_code_zero_data_retention_disabled` is a compliance activity type in the Claude API, returned from `GET /v1/compliance/activities` as an `OrgClaudeCodeZeroDataRetentionDisabled` object. It records that a primary owner disabled zero data retention for Claude Code. After that change, Claude Code content is retained according to the organization's data retention settings. The following request filters the feed to this type:

```
GET /v1/compliance/activities?activity_types[]=org_claude_code_zero_data_retention_disabled
```